**I deployed the Claude Office add-in and need to see its console on a Mac. What do I have to turn on first?**

On macOS you use Safari Web Inspector, and the debug command of Anthropic's claude-for-msft-365-install plugin lists three gates to open. The first is Office developer extras, a setting you write for each Office app from the command line. The second is Safari's Develop menu. The third is the macOS Developer Tools allowlist in System Settings, which applies on Sonoma and later. The debug command singles out that third gate in bold: "Gate 3 is the one everyone misses." All of this is needed because the add-in runs in an embedded WebView with no address bar and no built-in F12, so you attach the operating system's browser devtools instead.